**A config deploy landed mid-conversation and altered our `thinking` value while tool calls were outstanding. Logs show no failures, but cache misses jumped. Related?**

Yes, that matches what the Claude API does. When the `thinking` setting differs between the request that produced a tool call and the request that returns its result, no error comes back. The API serves the second request with thinking off, and it can strip thinking blocks that would leave the turn invalid. The change also makes cached messages miss, which accounts for your jump.

To see whether Claude thought on an affected request, look for `thinking` blocks in its response. For future deploys, hold the old value until Claude gives its full response, and apply the new one on the next turn.